**Matching the manifest to the imports after an `anthropic` 1.x upgrade**

After the code has been moved to version 1.x of the Claude API's Python SDK, the import statements decide which HTTP packages to declare. If the original library was there only to configure the SDK, its `httpx` entry goes away. If other code still calls, say, an inventory service through it, the entry stays. A project whose modules import the SDK's new HTTP library by name should list that library too, even though `anthropic` already installs it transitively. The package to add is `httpx2`.